**My manager keeps asking how often people actually say yes to the edits Claude Code suggests. Can I get that from the API somehow?**

Yes, from the `tool_actions` field of the Claude Code Usage Report (beta endpoint `GET /v1/organizations/usage_report/claude_code`). That field is keyed by tool type, and each tool's entry holds two numbers: `accepted`, the tool action proposals that the user accepted, and `rejected`, the proposals that the user turned down.

```json
"edit_tool": {
  "accepted": 25,
  "rejected": 3
}
```

Here the user accepted 25 proposals from `edit_tool` and rejected 3. Both values are counts, so you compute the percentage yourself: 25 accepted out of 28 is about 89%. The metrics are daily aggregates, and each request covers a single day.